**The shape of an inference profile ARN**

The ARN of an inference profile works on Amazon Bedrock as a substitute for the inference profile ID (a prefix, a period and a base model ID) when calling Claude. It follows this template:

```text
arn:aws:bedrock:{region}:{account-id}:inference-profile/{inference-profile-id}
```

Three placeholders get filled in: the AWS region, the account ID, and the inference profile ID. For Claude Opus 5.6 with the `global` prefix, the last placeholder becomes `global.anthropic.claude-opus-5-6`.